When Anthropic has verified who a plugin's developer is, the Claude marketplace shows this through a developer tier called Verified. The tier is defined in terms of the developer's identity. One plugin that carries it is Humantic AI, made by Humantic AI, Inc., which connects Claude to account research, people research, buyer signals and personalized email for sellers.